Model-generated references leave the owner of a Claude eval with two remedies. The first changes the grader: prefer a rubric or a pairwise judge over reference similarity, since similarity to a model's outputs rewards imitating that model rather than being right. The second keeps the references but has a human verify a sample of them first. Separately, a model's outputs must never serve as gold when that model is one side of an A vs B comparison.